An audit key that needs to see members' spend limits or pull usage and cost reports won't get that access from the audit scope. The Spend Limits API and the analytics APIs are among those that `read:org_audit` leaves out. On an Enterprise Admin API key, that scope stops at reads of user management, the Compliance API, the Plugins API, and two beta areas: the Connectors API and the IP allowlist.